# Why stopping the sandbox comes first when retiring a session

Retiring a session of a paused agent on a self-hosted Claude Managed Agents server follows a fixed sequence: complete all the steps to stop the sandbox, copy the files, and archive the session. Copying precedes archiving because an archive can't be undone and the session can lose `/workspace`. With the built-in roles, an administrator's pause also restricts the final step, since only an administrator can archive the session while that pause holds.

Stopping the sandbox is also the remedy for several kinds of work that outlive a pause.

*Commands may still be running.* The release's sandbox images usually end them at once, or within about 30 seconds if the worker still responds, but other workers can finish them.

*New writes may have begun.* During `pausing`, the status that precedes `paused`, any worker can start a queued command or file write. An "interrupted" entry in the session history doesn't exclude this.

*Background processes may be alive.* They last until the session's container or pod ends. If the worker runs outside a container or pod, they can persist after the worker has ended.

*Memory stores may be changing.* For up to an hour, the worker's token remains able to write to a memory store, including at `paused`. This case calls for all of the stop steps.

Two reviews accompany the stop. One checks whether the last tool calls took effect, and the other audits memory changes.